**`pricing.session_runtime_per_hour` starts at `"0"`**

`pricing.session_runtime_per_hour` is the price, in US dollars, of each hour that a session runs on a self-hosted Claude Managed Agents server. The server uses it to compute a session's cost for session budgets. Its default is `"0"`, so running time is priced at nothing until an operator changes it. The matching variable is `CMA_PRICING__SESSION_RUNTIME_PER_HOUR`. In the settings file the value is quoted, as all prices are:

```yaml
pricing:
  session_runtime_per_hour: "0"
```